**Our budgeted Claude Managed Agents session was created fine, then partway through it used a model that has no list price. Now it's stuck. Surely a much bigger cap fixes it?**

A bigger number won't help. Session budgets are measured in list cost, which prices usage at public list rates, and models without a list price can't be budgeted. Once a running budgeted session's usage includes such a model, attempts to change the budget are rejected.

The way to resume is to remove the budget by updating the session with `budget: null`. Decide deliberately, because removal is one-way: the budget can never be re-added, and the session runs without a spend ceiling from then on.